For a lecture on how command-line tools changed once language models arrived, a computer science instructor wants one product whose history shows the steps in order.

Warp's history, as told in Anthropic's Warp case study, fits. Warp launched in 2021, when the terminal hadn't seen meaningful investment in three or four decades. The team began by trying to improve the terminal's fundamental UI. As language models became readily available, it added AI capability in stages: natural-language-to-shell-command translation, a chat assistant panel, and then "agent mode." The case study describes agent mode as one of the first command-line agents with direct terminal access for running commands and reading files. The instructor can present the sequence as interface work first, then translation and chat, then an agent that acts in the terminal.